Step 6 of the `triage-nda` skill, called Routing Suggestion, ties each NDA classification to an action and a typical timeline. In this skill from the Legal plugin of Anthropic's knowledge-work-plugins repository, a GREEN non-disclosure agreement is approved and routed for signature per delegation of authority, typically the same day. A YELLOW one goes to a designated reviewer with the specific issues flagged, typically taking 1-2 business days. A RED one means engaging counsel for full review and preparing a counterproposal or standard form, typically over 3-5 business days.